A data analyst named Tomás leaves a Claude Code session running on his office workstation and later wants to look in on it from elsewhere and redirect it. His company, which is on an Enterprise plan, has just tightened its rules for that kind of access, and he wonders what changes for him.

The change is Trusted Devices, a beta feature that Anthropic announced on June 25, 2026 for Team and Enterprise organizations. When it is on, members have to verify their device before they can view or steer local Claude Code sessions remotely. That remote access is called Remote Control. Both activities fall under the rule, so Tomás needs a verified device even if he only wants to watch the session and not give it new direction. The requirement applies because an Owner in his organization turned on the setting named Require trusted devices.